**One request, two emails sent**

A custom tool that sends an email fires twice when the client starts it on the call's event and starts it again on seeing the call mentioned later. Claude Managed Agents sessions with async tools make this mistake possible, so the client must check whether it has already begun a call before running it. The repeated mention comes from idle events: the same call can appear in more than one `session.status_idle` event, even after the client has started working on it.